To keep an experimental fix away from his main checkout, Andre copies the whole repository into a scratch folder before every agent run. With the TypeScript Agent SDK he can drop that script, because the `EnterWorktree` tool creates and enters a temporary git worktree, a separate working copy for isolated work.

```typescript
type EnterWorktreeInput = {
  name?: string;
  path?: string;
};
```

When the worktree already exists, passing `path` switches into it and no new one is created. Both fields are optional, but `name` and `path` are mutually exclusive, so one call can't contain both.

A `path` target has limits. On first entry it must be a registered worktree of the current repository, or of a nested repository in a multi-repo workspace. From inside a worktree session it must sit under `.claude/worktrees/` of the session's repository.